**Second turn came from the backup model with no sign of a handover. Bug?**

*Turn one on `claude-fable-5` was refused and `claude-opus-4-8` answered. On turn two I set `fallbacks` again, and `claude-fable-5` doesn't appear anywhere in usage.*

That is sticky routing, part of the Claude API's server-side fallback beta (header `server-side-fallback-2026-07-01`). Once a fallback model has answered, later requests in that conversation that set `fallbacks` go directly to it, and the requested model doesn't run.

A turn served this way has its own shape. `content` includes no `fallback` blocks, the markers that normally record a handover after a model declines. `usage.iterations` contains a `fallback_message` entry and nothing for the model you requested. That combination is how you recognize a sticky turn in your logs.